Payday is Friday, and an HR generalist at an engineering consultancy has timesheets waiting for sign-off, a question about an employee's leave and a payroll run to get ready for. She tracks these in NetSuite and wants to know whether Claude has a skill for people-related tasks.

The NetSuite SuiteSkills plugin in the Claude marketplace includes `netsuite-suiteskills-workforce`, which is used for Workforce tasks. It names five: Payroll Clarity Readiness, Absence Management Advisor, Benefits Portfolio Monitor, Time Approval Review and Time Entry Creation.

The skill's description carries an instruction for Claude: "Select the matching runbook." Going by the names, her timesheets correspond to Time Approval Review, the leave question to Absence Management Advisor and the payroll preparation to Payroll Clarity Readiness.